Uploading your own expertise and then building an agent around it takes two Python SDK calls in Claude Managed Agents (beta), and only the agent call has `beta` in its path. Pre-built and uploaded skills can share the agent's list.

```python
import anthropic
from anthropic.lib import files_from_dir

client = anthropic.Anthropic()

skill = client.skills.create(files=files_from_dir("example_skill"))

agent = client.beta.agents.create(
    name="Report Writer",
    model="claude-opus-5-6",
    system="You write reports.",
    skills=[
        {"type": "anthropic", "skill_id": "docx"},
        {"type": "custom", "skill_id": skill.id},
    ],
)
```

The upload is `client.skills.create`; the agent, with its `name`, `model`, `system`, and `skills`, comes from `client.beta.agents.create`.